If a tool written for Claude's beta tool runner (the SDK's automatic tool loop) keeps failing in any language but Python, no SDK log will explain it. Put a catch inside the tool function and log there, ahead of the return or rethrow. In C#, that spot looks like this:

```csharp
catch (HttpRequestException ex)
{
    // Log here if you need to inspect the failure before Claude sees it.
    throw new BetaToolError($"Weather service unavailable: {ex.Message}");
}
```

Python developers get this record automatically for unhandled tool exceptions, with the whole stack trace, because that SDK reports them through the standard `logging` module.